**First time building an agent on the Claude API. Some responses end in `tool_use` and others in `pause_turn`. Do both mean I'm supposed to run a tool?**

Only the first one does. Both are values of `stop_reason`, the response field that says why the model stopped generating, and both leave work to continue, but they ask for different things.

With `stop_reason: "tool_use"`, Claude wants to call a tool. Your code executes that tool and then continues the conversation.

With `stop_reason: "pause_turn"`, the model has paused and can be resumed. This value belongs to agentic flows, and the next step is resuming the model.

Give each its own branch when you check `response.stop_reason` in Python, and keep both separate from `end_turn`, which is the value for a response that Claude finished naturally.